**Q: Concretely, how do I fence the analyzer subagent into train data in a `/claude-api hillclimb` run?**

Work from the file names. In this loop, which improves a Claude app against a fixed eval, traces are named `vN/traces/<id>_rep<k>.json`, and the train case ids are stored in `_state.json` under `train_ids`. List the exact paths whose `<id>` is in that list, or copy those files to a scratch directory. This Python example collects them for round `v2`:

```python
import glob, json

train_ids = json.load(open("_state.json"))["train_ids"]
paths = [p for i in train_ids
         for p in glob.glob(f"v2/traces/{i}_rep*.json")]
```

Pass `paths` to the analyzer, the subagent that proposes changes, and tell it explicitly not to read anything else under `traces/`, where the test transcripts also live.